When excavators come back to an equipment rental yard, a tool running Claude on Amazon Bedrock compares 14 large return photos with 8 PDF spec sheets. The developer counted only photos, saw 14, and did not expect the `invalid_request_error` about "many-image requests".

On Amazon Bedrock and on Claude Models on Google Cloud (Google managed), document blocks such as PDFs count together with `image` blocks toward a 20-image threshold. Here the total is 22. Past the threshold, a per-image dimension limit stricter than the usual 8000x8000 px applies to every image in the request, and larger images are rejected.

The yard's tool should add image blocks and document blocks together when it builds a request. It can then keep the sum at 20 or fewer, or resize the photos so that neither dimension exceeds 3,000 px. Either approach works on all platforms.